An administrator pins a model for the whole company through managed settings. Terminal sessions obey, but a tool with Claude Code built into it runs on a different model.

This happens when the embedding app sets `CLAUDE_CODE_PROVIDER_MANAGED_BY_HOST`. Claude Code then prefers that app's model configuration to four keys from every managed source: `model`, `fallbackModel`, `modelPicker` and `modelOverrides`. The app's configuration also beats the model-selection variables in a managed `env` block, for example `ANTHROPIC_MODEL` and the `ANTHROPIC_DEFAULT_*_MODEL` family.

One managed control survives. An `availableModels` allowlist from managed settings remains in force unless the app supplies a list of its own. The administrator should find out whether the app sets that variable and whether it brings its own allowlist, since editing the four managed keys won't change the result.